**Q: Some Claude Code plugins apparently install by running a command on the developer's machine. Can an admin prohibit that kind?**

Yes, with the `disableCommandPluginSources` managed setting. It blocks plugins with a `command` source, which is the type that installs by running a command on the user's machine. Those plugins can't install or update, and they stop loading in terminal sessions. The setting also blocks `headersHelper` commands.

Its reach ends there: it doesn't block other source types. To control which marketplaces (plugin catalogs) users can get plugins from, set the `strictKnownMarketplaces` allowlist or the `blockedMarketplaces` blocklist, which match the git repository, URL, or local path a marketplace is fetched from.